**A tool that is sometimes fast and sometimes slow**

One custom tool on the Claude Messages API can return an ordinary result for one call and a delayed result for the next, with the same definition. An application might give the work a few seconds and defer only if it's unfinished, defer every call of a slow tool, or add its own input such as `run_in_background` so that Claude decides. In every case, the reply is what makes the call async: a `tool_result` with `status: "running"`.

```json
{ "type": "tool_result", "tool_use_id": "toolu_01", "status": "running", "content": "The job is still running." }
```